External Storage, the Claude API's beta feature for registering a bucket in an organization's own cloud account, can be refused because of the region named for it. If `provider_config.region` holds a region where External Storage is not available, the response has HTTP status 400. Code that handles this case finds details of type `BetaUnsupportedRegionErrorDetails`, and the error code to match is `unsupported_region`.